A developer adding a "show reasoning" view to a podcast research tool keeps a comparison table of every Claude capability the product uses. One column records how each feature relates to data retention, and the row for the new view is still blank.

The view is built on streaming thinking summaries, a stable Claude API feature that sends a summary of Claude's thinking followed by the answer. It is eligible for zero data retention, abbreviated ZDR. The eligibility has a condition attached: restrictions apply to Covered Models. An accurate table entry records both parts, and he needs to check whether the model he selects is a Covered Model before treating the entry as unrestricted.

To build the view itself, the request passes `thinking={"type": "adaptive", "display": "summarized"}` to the Python SDK's `client.messages.stream`, and the code displays `thinking_delta` content separately from `text_delta` content.